**Runbook: retiring last season's catalogs from the Claude Files API**

This procedure removes outdated catalog PDFs from a workspace and confirms that they are gone. It assumes your application saved the `id` of each catalog when it was uploaded, and that `client` is a Python SDK `anthropic.Anthropic()` instance.

1. **Collect the IDs from your own records.** File IDs are server-side references, so never take them from end users or other untrusted sources.

2. **Delete each file.** Deletion is permanent, because the Files API cannot restore a removed file.

   ```python
   for file_id in retired_ids:
       client.files.delete(file_id)
   ```

3. **Verify with an `ids[]` lookup.** The list endpoint accepts specific file IDs as `ids[]` query parameters, which avoids paging through the whole workspace. One request holds 100 IDs at most, so 240 catalogs take three requests. Leave out `page` and `limit`, since neither is allowed alongside `ids[]`. The answer always fits on one page, with `next_page` set to `null`.

4. **Read absence as the signal.** An ID that resolves to no file in your workspace causes no error. The API drops it from `data` and returns whatever else it found. Compare what you asked for with what came back:

   ```python
   gone = set(retired_ids) - set(returned_ids)
   still_there = set(retired_ids) & set(returned_ids)
   ```

   Here `returned_ids` is the list of IDs you read from `data`.

5. **Allow a short delay.** Files become inaccessible shortly after deletion, so run the lookup again for anything in `still_there` before treating it as a failure.